# Troubleshooting: `claude plugin prune` removed nothing

`claude plugin prune` (alias `autoremove`) is the Claude Code shell command that deletes auto-installed plugin dependencies no installed plugin requires any longer. When a run leaves everything in place, match what you saw to one of these causes.

**The output says ``Not a TTY — run `claude plugin prune -y` to remove.``** Either stdin or stdout was not a terminal, as happens when you pipe or redirect the output. In that situation `-y`/`--yes` is required. Without it the command only prints the list of orphaned dependencies. Rerun it as:

```bash
claude plugin prune -y
```

A successful removal reports `Removed N auto-installed plugins: <names>`.

**The last line is `(dry run — nothing removed)`.** You passed `--dry-run`, which is a preview that lists orphans and deletes none of them. Drop the flag to remove them.

**A line starts with `Nothing to prune`.** The preview found no orphaned dependencies.

**The exit code was `0`, yet the plugins remain.** In an interactive terminal with no `-y`, the command asks `Remove? [y/N]` and acts only on your confirmation. Declining still exits `0`, because the code is the same for either answer.

**A plugin you no longer use was not on the list.** If you installed it yourself, `prune` will never remove it. A dependency that some installed plugin still needs is also left alone.